After shipping a lesson-quiz builder, a language-learning startup adds a pronunciation-feedback service with its own Okta app. The quickest path seems to be loosening the quiz builder's existing Claude API access config until both apps get through.

With Okta Workload Identity Federation, each service app should have a separate federation rule instead of sharing one. A federation rule matches claims in an Okta token and targets an Anthropic service account, and its `match` block should be as narrow as the use case allows.

So the quiz builder's rule stays as it is, and the new service gets a second rule. In that rule, `subject_prefix` holds the new app's full Client ID with no trailing `*`, and `audience` is `https://api.anthropic.com`. Removing `subject_prefix` to admit both apps would match every service app on that Okta authorization server, since they share one issuer.